"Can we just rename the bucket in Terraform and apply?" asks a developer on a podcast-transcript product, whose team wants stored Claude conversations to land somewhere new.

Their Google Cloud project runs Enterprise Frontier Safeguards (EFS, in beta) on Claude Models on Google Cloud (Google managed), where retained prompts and responses go to the platform's own bucket. Replacing that bucket means adding a new one, in this order:

1. Respond to the current bucket's open Safety Cases, the reports that appear when automated review finds possible misuse, and wait until they close.
2. In `main.tf`, add a second module block and output under new names, then run the Terraform commands again.
3. Set up notifications for the new bucket.
4. Sign in as an admin and save the new bucket.

The old bucket must stay working until it expires, because Anthropic still needs it for data already stored.